**Q: Can I give the EFS bucket a throwaway name now and rename it once we settle on a convention?**

Settle the convention first. When you offer Enterprise Frontier Safeguards (EFS, in beta) on Claude models on Google Cloud (Google managed), each Cloud Storage bucket needs a globally unique name, and neither its name nor its location can be changed later.

There is also a step that comes before creating anything. Turn on three services in each project that will hold a bucket or an encryption key:

```bash
gcloud services enable \
  storage.googleapis.com cloudkms.googleapis.com iam.googleapis.com \
  --project=BUCKET_PROJECT_ID
```

If the buckets and the key are in different projects, run the command for each of those projects.